Getting from raw overnight news to a note ready for distribution takes four steps in one of Anthropic's financial-services skills: gather events (Overnight Developments), lay them out in a template (Morning Note Format), react to any results from covered companies (Quick Takes on Earnings), and produce the deliverable (Output). That sequence, in that order, is the workflow of the morning-note skill, found in the earnings-reviewer plugin of the anthropics/financial-services GitHub repository.